**Worked Example: An Investor Screens a Market with Crunchbase MCP**

Consider an investor who wants to find promising private companies in one sector and keep watch on them. The steps below follow the capabilities that Crunchbase describes for Crunchbase MCP, its listing in the Claude marketplace.

**Step 1: Find candidates.** The investor starts by asking for high-growth companies in the sector. Crunchbase presents this as a core use, along with running diligence in seconds and acting on opportunities before other firms do.

**Step 2: Look at what may come next.** For the companies found, the investor asks for predictions. Crunchbase MCP forecasts what a company is likely to do next, with examples that include funding, acquisition, IPO, growth, shutdown and headcount cuts. It also supplies an estimated current valuation.

**Step 3: Rank the market.** Reading each company's profile in turn is unnecessary, according to Crunchbase, because every prediction comes with a confidence tier. The investor can use those tiers to order the whole market by likelihood, for instance by likelihood of funding. Crunchbase says the feature rests on 15M+ predictions that are refreshed weekly.

**Step 4: Save the shortlist.** The investor saves the strongest companies to a list. Four tools in Crunchbase MCP concern lists: `cb_list_create`, `cb_list_add_entities`, `cb_list_get` and `cb_list_query`.

**Step 5: Return later.** Once saved, the one-time search becomes a pipeline that the investor can revisit and monitor over time, adding companies as new ones are found.